An inventory agent for a hardware wholesaler uses Claude to load supplier price lists through a tool. On the biggest lists, the response ends partway through the tool call. The developer also has a one-line chat helper and wonders whether one fix covers both.

The price-list job matches Resumable Messages, a Claude API beta (header `resumption-2026-10-08`) that lets one assistant turn continue across requests with a resumption token. It is the right choice in three cases: a turn needs more output than one request allows, a turn needs more time than one request allows, or long responses stop in the middle of a sentence or a tool call.

The chat helper is a poor match. Resumable Messages are intended for long responses, and a short response might come back without a resumption token, so the application can't count on receiving one.